"Your care guide was rejected" is the email that customers of a houseplant subscription service keep getting, minutes before a perfectly good guide arrives. The developer's code treats any status other than a pass as a rejection.

The service uses outcomes in Claude Managed Agents (beta, header `managed-agents-2026-04-01`), where a grader checks the agent's work against a rubric. Its poller calls `GET /v1/sessions/{session_id}` and reads `outcome_evaluations[].result`. Three values of that field are not verdicts: `pending`, `running` and `evaluating` are reported until an evaluation completes. The fix is to send nothing and poll again when one of them appears:

```python
session = client.beta.sessions.retrieve(session.id)

for outcome in session.outcome_evaluations:
    if outcome.result in ("pending", "running", "evaluating"):
        print(f"{outcome.outcome_id}: evaluation not complete")
```

This Python check separates in-progress states from completed results such as `satisfied` or `failed`.